Two parents have shortlisted three newly built residences and cannot settle on one. He commutes by train, she drives to an office, and their son starts school in the autumn. What they lack is a view of where each building sits relative to those places.

The comparer-programmes-et-lieux skill, part of the M2Immo plugin in the Claude marketplace, addresses that question. It compares several new-build residences from the M2Immoneuf catalogue and places them on a map. It gives distances to reference places, which the French description lists as "travail, gare, école": work, train station and school. Those are the three places this family cares about. The skill also includes PDF plans. The residences being compared are ones in the M2Immoneuf catalogue.